Retiring an old app, or containing a compromised one, means ending its tokens and blocking new ones. For Swift apps that use App Attest with Claude for Foundation Models (beta), go to `platform.claude.com/keys/app-integrations` in the Claude Console. The list spans every workspace in your organization, so narrow it with the **Workspace** filter if needed. Be sure before you confirm, because the only route back is a new app integration plus an updated app carrying the new client ID. The command is **Revoke**, in the row's **More actions** (three dots) menu.